**Worked example: a workday with Claude Duet**

Priya runs a small consultancy in India on a Max plan and has an invitation to Claude Duet, the research preview of Claude available to invited Pro, Max, and Ultra users in the US, India, Indonesia, Brazil, and Japan. She had already connected Gmail, Google Calendar, Google Drive, and Stripe in Claude. Claude Duet works with the connectors she set up there, and she manages their access in her Claude settings.

**Morning.** Claude Duet looks across her email and calendar and gives her a brief of what most needs her attention. It has also taken a first step by drafting replies for her to review.

**Mid-morning.** She types, "Clear out anything in my inbox that I don't need to read." Claude Duet is designed to ask before it deletes anything, just as it is designed to ask before sending a message, paying, or signing a document.

**Late morning.** She records a voice message: "Pull together a brief on this company before my 2 pm meeting." She names no apps. Claude Duet works out which ones to use and how much effort the job takes. The research brief comes back as a file she can review and edit, and she finds it in the **Make** tab, where finished work appears. A financial model, slide deck, or dashboard would reach her the same way.

**Afternoon.** Her next request is, "Check Stripe for unpaid invoices and draft reminder emails for me to approve." Through the rest of the day, Claude Duet sends updates on the work in progress and follows up on threads that have gone quiet.